**Q: If I want a draft instead of a sent email in Zoom Mail, can I reuse my send payload and only change the URL?**

Yes. In the Zoom Mail REST API, creating a draft takes the same body as sending a message: a JSON object whose `raw` field holds the base64-encoded RFC 2822 message. The request goes to `https://api.zoom.us/v2/emails/mailboxes/{mailbox}/drafts` instead of the send endpoint. The Zoom Mail reference in the partner-built Zoom plugin for Claude makes this call, where `encodedMessage` is the encoded message:

```javascript
await fetch(
  `https://api.zoom.us/v2/emails/mailboxes/${mailbox}/drafts`,
  {
    method: 'POST',
    headers: {
      'Authorization': `Bearer ${accessToken}`,
      'Content-Type': 'application/json'
    },
    body: JSON.stringify({
      raw: encodedMessage
    })
  }
);
```

The method and both headers match the reference's send example as well.